**`computer_toolset_20260801`**

`computer_toolset_20260801` is the toolset through which Claude Fable 5.2 and Claude Mythos 5.2 support computer use. It replaces the earlier tool, `computer_20251124`: with these models, a `tools` entry of that older type returns a 400 error on every platform except Amazon Bedrock, where the earlier tool still works. To switch, drop the beta header, declare the toolset with no `name` or display dimensions, and update the agent loop for it.

```json
{"type": "computer_toolset_20260801"}
```